Gareth posts a chat message to his operations team whenever an admin adds or deletes a custom role in their Claude organization. The messages for new roles read well, but those for deletions print a blank where the name should be.

His script reads the Claude Compliance API feed at `GET /v1/compliance/activities`, and the two activity types differ in shape. `rbac_role_created` records that an admin created an RBAC (role-based access control) custom role and includes both `role_id` and `role_name`. `rbac_role_deleted` records that an admin deleted such a role and includes `role_id` but no `role_name`.

```
GET /v1/compliance/activities?activity_types[]=rbac_role_created&activity_types[]=rbac_role_deleted
```

Gareth stores each `role_id` with its `role_name` from the creation records and looks up the name when a deletion arrives. If he has no match, the message prints the ID.